After Tomás tightened his build agent so that a broken safety check stops the command, harmless commands such as listing a folder began to be refused too. His check only returns something when it spots trouble.

The check is a `PreToolUse` hook in the Claude Agent SDK for Python, a callback that runs before each matching tool call. A callback that returns nothing, such as a path with no `return`, counts as failing. Because his matcher sets `on_failure="block"` (Python Agent SDK v0.2.177 or later; `onFailure: "block"` in TypeScript Agent SDK v0.3.317 or later), that silent path blocks the action. The repair is to return `{}` whenever the callback has no opinion, so the normal permission flow applies:

```python
async def check_policy(input_data, tool_use_id, context):
    if "rm -rf" in str(input_data["tool_input"]):
        return {
            "hookSpecificOutput": {
                "hookEventName": input_data["hook_event_name"],
                "permissionDecision": "deny",
                "permissionDecisionReason": "Destructive command",
            }
        }
    return {}
```